**I'm writing down the config for our Zoom MCP setup so a teammate can reproduce it. What environment variables does it involve?**

The MCP OAuth setup guide for the Zoom plugin, a partner-built Claude plugin in Anthropic's knowledge-work-plugins repository, lists five:

```bash
ZOOM_CLIENT_ID=your_client_id
ZOOM_CLIENT_SECRET=your_client_secret
ZOOM_MCP_ACCESS_TOKEN=your_access_token
ZOOM_DOCS_MCP_ACCESS_TOKEN=your_docs_access_token
ZOOM_REFRESH_TOKEN=your_refresh_token
```

`ZOOM_CLIENT_ID` and `ZOOM_CLIENT_SECRET` hold the Zoom app's client credentials. `ZOOM_MCP_ACCESS_TOKEN` is the access token for the main Zoom MCP connector, while `ZOOM_DOCS_MCP_ACCESS_TOKEN` is the one for the dedicated Zoom Docs MCP connector. `ZOOM_REFRESH_TOKEN` holds the refresh token, which gets exchanged for a new access token and a replacement refresh token.